An empty set of open runs is required for one way out of a workflow-following loop in Claude Managed Agents (beta) and ignored by the other. The normal finish needs every dynamic workflow run ended and the agent's turn complete, which appears as a `session.status_idle` event whose `stop_reason.type` is `"end_turn"`. If the session itself ends, the loop stops even with run IDs still in the set, and the signal for that is `session.status_terminated`. No third event breaks the loop.